Claude filters its gift suggestions to match a budget when the user states one upfront. The budget can be set per recipient, as in "$50 per person," or per item, as in "$15-20 per item." Giving the figure at the start of the conversation, for example when planning stocking stuffers for a family, prevents Claude from offering great ideas that the user can't actually use.